**Code review: a homemade HTML page for eval inputs**

A pull request adds a Python script so that a reviewer can skim the inputs of an eval for a Claude-powered app. The cases come from support tickets and logs.

```python
html = "".join(f"<h2>{c['id']}</h2><div>{c['text']}</div>" for c in cases)
open("inputs.html", "w").write(html)
```

**Blocking: untrusted text goes straight into HTML.** Eval inputs taken from transcripts, tickets and logs have to be treated as untrusted. This script interpolates them into a hand-written page, so a ticket containing a `<script>` tag would execute in the browser of whoever opens `inputs.html`.

**Option one: use the report builder.** The `/claude-api build-eval` workflow includes a report builder that produces `report.html` from cases already in the results row shape, the format the eval runner emits. It escapes, sanitizes and sandboxes case text, and it is the single HTML surface meant for this content.

**Option two: stay in markdown.** Write a table with `id`, `tags`, `expected` and the path of any attached file, then give each case its own section with the text in a fenced block. One detail needs care. A ticket may itself contain a line of backticks, and a fence that is too short can be closed by it. Choose a fence with more backticks than any run found in the case.

**Question for the author.** Does the reviewer already use a viewer or notebook for prompts and transcripts? If so, delivering the inputs there is preferable to introducing a new format, since people read what fits their workflow.

Requested change: delete the ad-hoc page and adopt one of these routes.